**`[task]`, `[clock]` and `[report]` log entries**

`[task]`, `[clock]` and `[report]` are the entry types with which the agent loop records what each agent was shown in the Python Claude Cookbook recipe "Multi-agent teams under latency pressure and budgets". They go into the run's log, kept on the `Hub` object that holds shared state, and can be read back once the run ends. The `log` helper stores seconds, agent name and text, and prints nothing:

```python
log(hub, clock, name, f"[task] {task}")
log(hub, clock, name, f"[clock] {line}")
```